A site reliability engineer asks Claude to clean up a working tree and is then pulled into a half-hour meeting. On the way she remembers that a `git clean` was waiting for her approval, and she worries it will go ahead by itself.

With the Blast Radius mod for Claude Code, it won't. The mod holds a risky shell command and offers two buttons, Proceed and Cancel. If nobody answers within 10 minutes, the command is refused, so her untracked files are still there when she returns.

Interrupting has the same result. Had she pressed Esc to interrupt the turn before leaving her desk, Blast Radius would have refused the held command then. If she still wants the cleanup after the meeting, she can ask Claude for it again and press `1` for Proceed.